Everything in a car-sharing startup's workflow runs inside containers, even small chores such as reformatting a JSON file or searching the repository. The lead developer planned to give an agent the same container-wrapped commands.

In a cloud sandbox of Claude Managed Agents (beta), `docker` is among the development tools, but its availability is limited, so it is a weak base for routine steps. The chores can use tools that are installed directly:

- Version control and HTTP: `git`, `curl`, `wget`
- JSON and YAML: `jq`, `yq`
- Archives: `tar`, `zip`, `unzip`
- Builds: `make`, `cmake`
- Search and text: `rg` (ripgrep), `sed`, `awk`, `grep`, `diff`, `patch`
- Editors and terminal: `vim`, `nano`, `tmux`

The developer rewrites the agent's instructions to call `jq` and `rg` themselves and tests any remaining `docker` step before depending on it. This toolset applies to `cloud` environments on Anthropic-managed infrastructure.